`session.outcome_evaluations`, in the Python SDK for Claude Managed Agents (beta), is an iterable of entries that each carry an `outcome_id` and a `result`. An outcome is a rubric-graded goal that the agent iterates on until a terminal result. Retrieving the session first gives the loop current data:

```python
session = client.beta.sessions.retrieve(session.id)
for ev in session.outcome_evaluations:
    print(f"{ev.outcome_id}: {ev.result}")  # outc_01a...: satisfied
```

The trailing comment shows the form of a printed line: the outcome ID, then the result, here `satisfied`.